**Q: Before I trust Anthropic's numbers on limiting output length for Claude agents, what was the test setup?**

Anthropic used an internal set of about 130 repository tasks, run through a plain API agent loop with one attempt per task. The variable was the output cap, the most tokens the model may generate in one turn, set to 16,384, 64,000 or 128,000. Claude Fable 5.1 ran on August 20, 2026, and Claude Opus 5.5 ran on September 19, 2026, at its default effort, `medium`. Claude Fable 5.2 used the same loop. In the Opus 5.5 and Fable 5.2 runs, a turn that reached the cap ended the whole attempt, so keep that rule in mind when you compare the results with your own loop.